**Q: What string format does caption text use in the Windows Zoom Meeting SDK, and do I need to convert it?**

Caption text arrives as `zchar_t*`, which is a wide string. The Windows Meeting SDK captions guide in the Zoom plugin lists Unicode handling as a common pitfall and says to convert the text to UTF-8 for display. You can see the type in the `ccMsg` parameter of `onClosedCaptionMsgReceived`, the `IClosedCaptionControllerEvent` callback that is called when a manual closed caption is received:

```cpp
virtual void onClosedCaptionMsgReceived(
    const zchar_t* ccMsg,
    unsigned int sender_id,
    time_t time
) override;
```